**Seeing which custom skills a workspace holds**

To find out which skills have already been uploaded to your workspace, along with each one's ID, readable name, newest version and creation and update times, ask the Skills API for a list filtered to custom skills. The items arrive in `.data`, carrying `id`, `display_name`, `latest_version_id`, `created_at` and `updated_at`. With the Anthropic Python SDK, the method used in the Claude Cookbook's October 15, 2025 custom Skills tutorial is `client.skills.list`, called with `source="custom"`.

```python
for skill in client.skills.list(source="custom").data:
    print(skill.id, skill.display_name, skill.latest_version_id)
    print(skill.created_at, skill.updated_at)
```